An auction house's lot-description service asks for JSON and sometimes runs a server tool first. After a refusal, its own retry with the fallback credit token came back as a 400 error, and the on-call engineer needs a rule.

With server-side fallback on the Claude API (beta header `server-side-fallback-2026-07-01`), a refusal that follows output not matching the schema can end fallback, with or without streaming. This holds when the requested model or a fallback model is later than Claude 5.5. If the mismatched output was a tool call, the refusal has no fallback credit token at all. If it was JSON output, redeeming the token can produce that 400.

The next step depends on the server tool. When none ran, resend the request without the token. When one did run, pass the error back to the caller, since a retry would run the tool again and bill it again.